# How to set up the Anthropic Computer Use Demo for development

The Anthropic Computer Use Demo is the `computer-use-demo` project in the anthropics/claude-quickstarts GitHub repository. It provides an environment and tools that Claude can use to control a desktop computer, and it runs in a Docker container. Developers who want to change its code follow these steps.

**1. Prepare the local environment.** Run the setup script, which configures a venv (a Python virtual environment), installs development dependencies and installs pre-commit hooks.

```bash
./setup.sh
```

**2. Build the image, if you want to.** A manual build is optional.

```bash
docker build . -t computer-use-demo:local
```

If you skip the build, use `ghcr.io/anthropics/anthropic-quickstarts:computer-use-demo-latest` in place of `computer-use-demo:local` in step 4.

**3. Export your API key.**

```bash
export ANTHROPIC_API_KEY=%your_api_key%
```

**4. Start the container.**

```bash
docker run \
    -e ANTHROPIC_API_KEY=$ANTHROPIC_API_KEY \
    -v $(pwd)/computer_use_demo:/home/computeruse/computer_use_demo/ `# mount local python module for development` \
    -v $HOME/.anthropic:/home/computeruse/.anthropic \
    -p 5900:5900 \
    -p 8501:8501 \
    -p 6080:6080 \
    -p 8080:8080 \
    -it computer-use-demo:local
```

The `-e` flag hands the exported key to the container. The first `-v` flag mounts the local Python module, `computer_use_demo`, at `/home/computeruse/computer_use_demo/`, which lets you edit its files from the host. The second `-v` flag mounts `$HOME/.anthropic` at `/home/computeruse/.anthropic`. Four `-p` flags publish ports 5900, 8501, 6080 and 8080, and the image runs with `-it`.

**5. Open the app.** Once the container is running, http://localhost:8080 shows the combined interface with both the agent chat and the desktop view.

Computer use is a beta feature with risks distinct from those of standard API features or chat interfaces. Anthropic suggests precautions such as using a dedicated virtual machine or container with minimal privileges and keeping sensitive data, such as account login information, away from the model.